**The `mid-conversation-output-config-2026-07-01` beta**

The Claude API beta `mid-conversation-output-config-2026-07-01` lets a conversation raise effort without losing its prompt cache. The top-level `output_config` stays fixed on every request, because changing it would invalidate cached messages. The new level goes in an empty system message placed just before the user message that needs more care. In Python, with `history` as the message list and `extra` as the added request arguments:

```python
EFFORT_BETA = "mid-conversation-output-config-2026-07-01"
extra = {"betas": [EFFORT_BETA], "output_config": {"effort": "low"}}

history.append({"role": "system", "content": [], "output_config": {"effort": "high"}})
history.append({"role": "user", "content": hard_request})
```

It works on Claude 5.5 models with adaptive thinking, except Haiku 5.5 with thinking off and Sonnet 5.5 with `between_tools`.